The `edgartools-sec-data` skill in anthropics/cwc-workshops gives three rules under "Units and reporting hygiene". Statement values from `edgartools` are typically raw USD, so the agent converts them to millions when reporting and labels them. It always states which filing a number came from, giving the form, fiscal period and filing date. If a figure is missing or ambiguous in XBRL, it says so rather than estimating.

```python
value / 1e6   # raw USD to millions
```